An infrastructure engineer is leaving a cinema chain, and she was one of three people who held the server API key for its self-hosted Claude Managed Agents server. The offboarding checklist says "rotate the key" and nothing more about her recurring agents.

That checklist needs another line. Scheduled deployments, the agents that the server runs at set times, keep running after the key is replaced if they were created with it, and they run with an administrator's access. To find them, an administrator lists scheduled deployments with `server` as the subject:

```
created_by_ids[]=server
```

The request must send both the `managed-agents-2026-04-01` and `self-hosted-2026-12-01` betas, or the server lists everyone's deployments. The administrator then reviews the results. Deployments that she created under her own sign-in are a separate search, made with her own subject.